A Claude Enterprise organization that doesn't plan to track spend by cost code can simply leave the feature alone, since nothing changes until an Owner creates the first tag. Disabling it entirely is handled by contacting the organization's account team. The feature in question is project tags, which eligible organizations receive automatically with no setting to turn on.